`action={"type": "allow"}`, passed to `domains.create` in the Python SDK along with a Bundle's `capp_` ID and hosts, lets Claude reach those hosts from a Claude Tag Bundle. The Claude Tag API is in beta for Claude Enterprise organizations only.

```python
client = anthropic.Anthropic()

domain = client.beta.organization.claude_tag.bundles.domains.create(
    "capp_011CZkZjLP1cWxj5EtMmdgbq",
    match={"hosts": ["status.example.com"]},
    action={"type": "allow"},
)

print(domain.id)
```

The printed value is the new domain entry's ID. Because only hosts were sent, the entry allows just `GET`, `HEAD`, and `OPTIONS` on port 443, which can remove access that Claude's sandbox environment already granted.